**Renaming a vault is a file edit, but pruning it destroys secrets**

Changing a Claude Managed Agents vault's name takes an edit to its file and another sync, and the credentials inside are neither read nor compared along the way. Those credentials arrive by a separate route, either an SDK or `ant beta:vaults:credentials create`. Removal is the dangerous operation, because the vault gets archived and its secrets are purged. That outcome follows from removing the vault with `--prune` on `ant apply` (Anthropic CLI 2.18.0 or later), which otherwise treats vaults as containers only.